**Our desktop client draws its own controls. Do the web button's specs still bind us, and where does the logo come from?**

The specs still apply. For a Claude Platform OAuth button built without HTML, such as in a desktop or mobile app, the logo is the file `claude-logo.svg`, an SVG with viewBox `0 0 24 24` and fill `#D97757`. The button takes the same light or dark colors and the same sizes as the HTML version, for example a 40-pixel height and a 20 by 20 pixel logo with 14-pixel text.

If you resize it, scale everything together with the font size, except the border and focus outline. Hide the logo from screen readers too. Claude Platform OAuth is a Beta Service that can change and might not suit production use.